**Side by side: two ways to deliver the batching sentence to Claude Fable 5.1**

In coding and computer-use loops, Claude Fable 5.1 might request independent tool calls one turn at a time. One sentence addresses this by telling the model to note its needs privately and then ask for everything independent at once:

```python
BATCH_NUDGE = (
    "First privately list what you need next; then request every item "
    "that doesn't depend on another's result in this one response."
)
```

The sentence belongs at the end of the current request, and it goes out again whenever tool results are returned. The Claude API offers two places to put it.

| | Turn-scoped system message | Text block |
|---|---|---|
| Status | Beta | No beta needed |
| Header | `mid-conversation-system-clear-at-2026-08-21` | None |
| Position | Its own entry, right after the user message with the results | Inside that same user message, after the `tool_result` blocks |
| User turn holds | Only the tool results | The tool results, then the sentence |

A system entry in `messages` becomes turn-scoped when it carries `clear_at: "next_user_message"`. The API clears it once a later user message exists, which leaves the model reading just the newest copy. In Python, with `tool_results` as the list of result blocks, the beta route takes two appends in this order:

```python
messages.append({"role": "user", "content": tool_results})
messages.append(
    {"role": "system", "content": BATCH_NUDGE, "clear_at": "next_user_message"}
)
```

Earlier copies of that system entry must stay unchanged, since deleting or rewriting them invalidates the thinking blocks that follow them. A team that has not enabled the beta uses the right-hand column, keeping the text block behind the results rather than in front of them.